Signing in from the command line to a self-hosted Claude Managed Agents server starts with the right directory and a valid address. The directory is the top level of the extracted archive. The address is the server's `https://` URL, and `http://` qualifies only when it points to `::1`, `127.0.0.1`, or `localhost`. With both in place, and after an administrator has set up terminal login in the identity provider and the settings file, the developer enters `./cma-server-admin login https://cma.example.com`, substituting the real server URL.